**How to defer a request to NEXT-DIRECTIONS.md**

Founders using Anthropic's launch-your-agent skill often ask for things that the first version (v0) of their Claude Managed Agent will not include. The skill handles such requests in four steps.

1. **Classify the request.** Among boundary concerns, only the iteration bound and behavioral never-dos are v0 work. The rest is hardening, captured under Next directions so that the founder can apply it after the session.
2. **Record it immediately.** The item goes into `NEXT-DIRECTIONS.md`, the version plan, at whatever point in the session it arises, and it is slotted into a numbered later version (v1, v2, …).
3. **Give the exact mechanism and a doc link.** Take the concern "Only touch these specific sites/APIs". The entry names two separate controls, and both are usually wanted. What the web tools can reach is set with `allowed_domains` (or `blocked_domains`) on the `web_search` / `web_fetch` entries of the toolset's `configs`. What bash, curl and SDKs in the sandbox can reach is set with environment `networking: limited` and `allowed_hosts`, plus `allow_mcp_servers` / `allow_package_managers`. The environment setting has no authority over the web tools.
4. **Present it as a planned release.** The file should read as a sequence of releases and not as a list of cuts. Besides network allowlists, it covers write actions with approval gates, vault credentials not yet in hand, multiagent stages, self-hosted sandboxes and Dreams.

Interfaces follow the same versioning. A solo founder needs only the launch scripts with `ant` or curl, and a small team uses the Console's session list and session viewer together with the generated agent-overview page. A generated interface, which Claude Code builds in a follow-up session, is offered when it suits the need and is assigned to v1.